**Q: Why XML between orchestrator and workers? Can it break?**

In the Claude Cookbook's Python recipe "Orchestrator workers" (December 19, 2024), a central orchestrator LLM plans a task and writes structured subtask descriptions in XML, and worker LLMs then carry those subtasks out. XML-based communication was chosen for structured coordination: it gives your code a predictable format, so responses parse reliably.

Yes, it can break. XML parsing can fail if a model doesn't follow the format exactly, and the recipe names this as one of the pattern's failure modes. If you run into that problem, the alternative it suggests considering is JSON for the same communication.